A `bundle_credential` object is what the Claude Tag API (beta, Claude Enterprise only) sends back after a credential is added to a Claude Tag Bundle. It describes the credential and omits the secret. Its `id` begins with `apc_` and is needed by later requests. For the `bearer` type, `auth` lists header names with no values:

```json
{
  "type": "bundle_credential",
  "id": "apc_01SvpyRQK3nN6eH9uhRA7n1q",
  "bundle_id": "capp_011CZkZjLP1cWxj5EtMmdgbq",
  "display_name": "Billing API",
  "allowed_hosts": ["billing.example.com"],
  "path_prefixes": [],
  "auth": {
    "type": "bearer",
    "headers": [{ "name": "Authorization" }]
  },
  "read_only": false,
  "last_used_at": null,
  "created_at": "2026-12-10T09:30:12Z",
  "updated_at": "2026-12-10T09:30:12Z"
}
```